**My team already has a Tines 3B tenant, and I keep jumping between it and Claude all day. If I add the Tines 3B connector, do I still have to switch over to 3B to get real work done?**

For the work the connector covers, you don't. The Tines 3B connector lets Claude operate directly in your 3B tenant, all through a conversation. Claude can build workflows, run them, and ship them, and it can also manage the workspace that surrounds them. The Claude marketplace listing sums it up as creating, testing, and shipping apps, agents, and automations on Tines 3B "without leaving Claude."